Developers who need a Claude agent to reason in the gaps between its tool calls, and to carry that reasoning into later turns of a conversation, have a sample project to follow. The project is a small inventory agent, and it uses thinking, which is the work Claude does ahead of its answer. In the Claude Platform thinking documentation, it appears under the title "Build an agent that thinks across tool calls".